`/matter-intake` is the handoff target that the `demand-received` skill uses when a user chooses to create a matter from an inbound demand letter. Both skills belong to the litigation-legal plugin in Anthropic's claude-for-legal repository. The skill instructs Claude to pre-populate the intake with the counterparty, the type, an initial theory framed defensively, and a source field marking the demand as inbound:

```
source: demand-letter
```